A university lecturer wants to split a seminar into groups to discuss predictions about AI in programming, with each group taking a different angle. She needs a sensible way to divide the material.

Anthropic's 2026 Agentic Coding Trends Report already supplies one, because it sorts its eight predicted trends into three categories. Foundation trends are those that Anthropic believes will reshape how development work happens. Capability trends look to expand what agents, the AI systems doing coding work, can accomplish. Impact trends are those that Anthropic anticipates will affect business outcomes and organizational structures.

She can assign one category to each of three groups: one examines how development work changes, another what agents can do, and the third the effects on businesses and their organization. All eight trends are Anthropic's predictions for 2026, not certainties.